The WARNING badge in the Claude API skill's hillclimb `report.html` is attached to any variant whose entry in the v2 state has a `suspicious.note`. Hovering over the badge reveals the text of the note. The badge does not remove anything: the flagged variant keeps its place in every table and chart, so its scores stay visible beside those of the other variants.